A writer has two Ubuntu machines. On one, a keyboard shortcut reaches Claude from whatever program he's in; on the other, the same keys do nothing. The first runs an X11 session and the second runs native Wayland.

The shortcut is the Quick Entry global hotkey in the Claude desktop app, and in the Linux beta its support depends on the display system. On X11 it works. On native Wayland it requires the desktop environment's GlobalShortcuts portal. So the thing to check on the second machine is whether its desktop environment provides that portal. If it doesn't, the hotkey's requirement isn't met under native Wayland, and an X11 session is where he can count on it working.